`Claude <noreply@anthropic.com>` is the author and committer of the commits that PR Steward, Claude's agent for GitHub pull requests, pushes as fixes. To undo one of those fixes, follow this order:

1. Stop PR Steward, by commenting `@claude stop` or removing the `claude-pr-steward-watching` label.
2. Revert the commits by `Claude <noreply@anthropic.com>` that you want to undo.

Stopping comes first because PR Steward can make the same fix again after a revert.